`code_execution_result` is the object that holds the output of Claude's finished script in programmatic tool calling, the Claude API feature for calling tools from code (code execution version `code_execution_20260120` or later). Its fields are `stdout`, `stderr`, `return_code` and `content`. It sits in the `content` of a `code_execution_tool_result` block, which appears once all tool calls are satisfied and the code completes. That block's `tool_use_id` is the `srvtoolu_...` ID of the code execution call.

```json
{
  "type": "code_execution_tool_result",
  "tool_use_id": "srvtoolu_xyz789",
  "content": {
    "type": "code_execution_result",
    "stdout": "Analysis complete. Top 5 customers identified from 847 total records.",
    "stderr": "",
    "return_code": 0,
    "content": []
  }
}
```